During licensing talks, a business development lead wants to paste a paragraph from an internal patent memo into an email to the patent owner, hoping to show that the company's product misses one claim element.

The memo came from the `/ip-legal:fto-triage` skill in Anthropic's claude-for-legal ip-legal plugin, which builds first-pass claim charts, element-by-element comparisons of a product against the most plausible patents. Among the things the skill does not do, it lists quoting its outputs to counterparties or non-privileged audiences. Its stated reason is short: "This is a privileged research document." The patent owner in a licensing negotiation is a counterparty, so the skill will not quote the memo's analysis for that email. The memo is also only a triage, and the skill says patent counsel decides uncertain points.